A change of target is what `/claude-api hillclimb` offers when a failure in a Claude-powered app's eval matches none of the five root-cause buckets: artifact gap, grader disagreement, harness/infra, structural and variance. The poor fit carries information of its own, since it suggests the artifact being tuned may not be the bottleneck for that slice of cases. Such a failure should not be forced into the nearest bucket.